**Prompt caching comes first among Claude cost levers**

Prompt caching is the lever to turn on before any other on Claude Platform, and it was usually the largest one in Anthropic's measurements. The reason lies in how agentic tasks run: by default, each turn resends the entire growing conversation, including the system prompt, the tool definitions and every prior turn. Task cost therefore grows with roughly the square of the turn count. Caching bills that repeated prefix at the lower cache-read rate.